**What is CREparser Deal Review? I saw the name in the Claude marketplace.**

CREparser Deal Review is a connector listed in the Claude marketplace on claude.com, where an "Add to Claude" button lets you add it to Claude. Its listing sums it up in one line: "Cited reviews of rent rolls, T12s, OMs, loans and leases." The work it targets is commercial real estate. A T12 is a property's operating statement, and OM stands for offering memorandum. "Cited" refers to the listing's statement that each figure links back to the highlighted passage or spreadsheet cells it came from, so a reviewer can check a number against the original document.